Students who want a structured way to approach their AI interactions can rely on four competencies that work together: Delegation, Description, Discernment and Diligence. Combined, they produce genuine AI Fluency. Since every one of the names starts with D, the set is known as the 4Ds or the 4D Framework, and its other name is the AI Fluency Framework. Claude Academy introduces it in the course called AI Fluency for Students.